The moments when engineers corrected Claude make good test cases for evaluating a skill or workflow. To find them, a team can ask Claude to go through records of past use and report how engineers really used that skill or workflow. Claude can extract the corrections along with the tasks it was given and the models, settings and costs involved. Anthropic's December 17, 2026 article "The path to an AI-native SDLC" suggests this approach for teams that save session transcripts.